How much of each store's Claude bill comes from shared claude.ai projects, as opposed to individual chats and sessions? A furniture franchise wants that split on its regional scorecard, and the current report gives only one total per cost code.

That report groups Usage and Cost Analytics API data by `tags.claude_apps[cost_code]`. Adding `claude_project_id` as a second grouping exposes the project share. With the Python SDK, the call to `client.beta.organization.analytics.cost.list` takes:

```python
group_by=["tags.claude_apps[cost_code]", "claude_project_id"]
```

For each cost code, the scorecard adds up the rows that have a project ID, and that sum is the part of the code's cost that comes from projects. Grouping by `tags.claude_apps` has limits, which are worth checking before this extra dimension goes in. The report is in beta and restricted to eligible Claude Enterprise organizations.